The `/explore-data` skill, part of the data analyst plugin in Anthropic's knowledge-work-plugins GitHub repository, ends its workflow with step 7, "Recommend Follow-Up Analyses." In that step Claude is told to suggest 3-5 specific analyses the user could run next. The skill gives five example patterns: a trend analysis on a metric by a time column grouped by a dimension, a distribution deep-dive on a skewed column to understand outliers, a data quality investigation on a problematic column, a correlation analysis between two metrics, and a cohort analysis using a date column and a status column.